**Are skills just static instructions, or can I pass input into one? I'm using both Claude Code and the Agent SDK.**

They can take arguments. A skill, which is a `SKILL.md` file of instructions, can use the substitutions `$ARGUMENTS`, `$0`, and `$1` to receive arguments passed to it. Skills also support named arguments and the `${CLAUDE_*}` variables.

All of this comes from the Claude Code skills guide, whose authoring guidance applies to Claude Agent SDK sessions as well as to Claude Code. Its section on passing arguments to skills introduces the first three substitutions, and its full substitution table adds the named arguments and the `${CLAUDE_*}` variables.